A certificate authority (CA) added with a setup token stays on a Claude Enterprise MCP tunnel even after the token is revoked. Each token therefore calls for a fingerprint check that covers all installs of the tunnel, stopped ones and those sharing a cluster or host included. Expect an added host to use the CA of its first host, and don't look for a forward proxy's CA. After you print the fingerprints, an Owner matches them against **Certificates** on the tunnel's page.